**Q: Having three HTTP client libraries in one codebase is untidy, but it isn't a security problem, right?**

It is a security problem, according to Anthropic's article "Preparing your security program for AI-accelerated offense." Most large codebases, Anthropic says, accumulate multiple libraries doing the same job, such as several HTTP clients or several JSON parsers. That redundancy gives attackers more opportunity and brings you no functional gain. The suggested check is to point a large language model (LLM) at a lockfile and ask which dependencies overlap, and what migration and consolidation would look like. Anthropic describes this as "a one-hour exercise that often pays off."